**Command files in `.claude/commands/` and their frontmatter**

A command file in Claude Code is a custom command stored in `.claude/commands/`, such as `.claude/commands/deploy.md`. Custom commands have been merged into skills, and existing command files keep working. A command file accepts the same YAML frontmatter fields as a skill's `SKILL.md`, with two exceptions: `name` and `paths`. Fields such as `description` and `disable-model-invocation` are therefore available in a command file.